**Tag sources in tres-erp-rule-suggestions**

According to `tres-erp-rule-suggestions`, a skill in the TRES Finance plugin for Claude Code, Tres Finance transaction tags have two sources. Classification activities are system-assigned, such as INTERNAL TRANSFER and STAKING REWARDS. Custom activity labels are user-assigned. The skill groups by a different field for each:

```graphql
groupBy: ["tx.classification.activity"]
groupBy: ["tx.customActivityLabel.labelValue"]
```

The two are equivalent for the rule engine's `tags` filters, and a custom label overrides the classification where both exist.